**Delivering a finished job's outcome when Claude's reply was empty**

A message on the Claude Messages API can contain only one result per tool call. That matters with async tools in this sequence: you marked job 12 as running, Claude returned an empty response that you dropped, and the job completed. The outcome can't sit beside the earlier block in the last `user` message, so it takes that block's place and still names the job:

```json
{"role": "user", "content": [{"type": "tool_result", "tool_use_id": "toolu_01", "content": "Job 12: 227 passed, 1 failed: test_login"}]}
```

The block that was overwritten is the call's first running result, the one that had `status: "running"`.